**Audit logs and recordkeeping for registered investment advisers**

Audit logs that support recordkeeping are the reason Anthropic points registered investment advisers toward a particular plan type. In its own words: "We recommend Enterprise plans for registered investment advisers, for the audit logs that support recordkeeping." Anthropic gave this advice when announcing its plugin that bundles advisor skills with connectors to portfolio platforms and planning tools, Claude for Financial Advisors.